**Q: At which point in the Enterprise Frontier Safeguards setup does our own key get bound to the workspace, and is there homework before that?**

The binding happens as you turn on Enterprise Frontier Safeguards (EFS, in beta) for the workspace. On Claude Models on Google Cloud (Anthropic managed), you pick your registered customer-managed key under **Encryption key** in the Claude Console, alongside the EFS card and your storage, and then save or create the workspace.

The homework is reading the limitations of customer-managed keys, and it has to be done before you save or create. Attaching a key is permanent, so there's no later step where you take it back. If you select no key, the workspace uses an Anthropic-managed one.